Suppose a paralegal tool built on Claude must find answers across a library of very long contracts, and pulling up the wrong document would defeat its purpose. Both traits of that project, lengthy documents and a critical need for exact retrieval, mark cases where the standard search technique may not be enough. That standard technique, the one normally involved when an LLM searches a document collection, is retrieval-augmented generation, abbreviated RAG, and in its basic form it can fall short here.